To keep payloads tidy, a client author named Rafael rebuilds the conversation history from a short list of known fields and drops everything else from earlier tool calls and their answers. A reviewer asks whether the discarded metadata mattered.

It does in Model Context Protocol (MCP) sampling. `ToolUseContent` (the assistant's request to call a tool) and `ToolResultContent` (the result sent back to the assistant) each have an optional `_meta` field of type `MetaObject`. Clients SHOULD preserve `_meta` when they include tool uses or tool results in subsequent sampling requests, because keeping it enables caching optimizations.

Rafael's fix is to add `_meta` to the fields he copies for both block types whenever it is present. Both interfaces are deprecated as of protocol version 2026-07-28 (SEP-2577) and remain in the specification for at least twelve months.